"Times are in 24-hour format, local to the venue." A developer of a conference scheduling tool wrote that sentence to explain the JSON that the model should produce for each session. After switching the OpenAI SDK client over to Claude, he edits the sentence several times and sees no sign that it matters.

The sentence sits in `response_format.json_schema.description`, and Anthropic's OpenAI SDK compatibility layer ignores that field. The layer is what lets OpenAI client code send Chat Completions requests to the Claude API. For the explanation to reach Claude, it has to move into a `description` inside `schema`, so that it becomes part of the JSON Schema itself. The rest of the request still needs the one `response_format` form that the layer accepts, which is `json_schema` with `strict: true`. Any other value, such as `json_object` or `text`, returns a 400 error.